Sending the same `anthropic-beta` header values across a whole Anthropic Terraform provider configuration can be done once, in the provider block. The values reach each resource and data source that has its own `betas` attribute, and they are added to that attribute's values instead of replacing them. The provider argument for this is a list of strings, also named `betas`.